Picture a team lead who wants one screen where she can rank unscheduled work and pull some of it into the next iteration. The Canopy build plan (`prompts/canopy/BUILD_PLAN.md` in Anthropic's archived repository anthropics/riv2025-long-horizon-coding-agent-demo) specifies such a screen for Canopy, a JIRA-like app: the backlog view.

Active and future sprints appear at the top as collapsible sections. Each shows the sprint name, which is editable inline, the date range, story points completed as "X of Y", the issue count, and "Start Sprint" / "Complete Sprint" actions. All unscheduled issues sit in a separate section headed "Backlog", with its own issue count and story points total. To prioritize, she would drag issues up or down within that section. To plan, she would drag an issue into a sprint section, and the drop zone highlights while she drags.